Customers of a résumé-tailoring service buy prepaid credits, and the developer sets each agent run's spending limit to exactly the credit balance. Some runs finish slightly over, which leaves accounts negative.

That overshoot is expected with a session budget in Claude Managed Agents, because enforcement is a pre-request gate. Before every model request, the platform checks whether consumed list cost (usage priced at public list rates) has reached the cap, and it pauses the thread if so. A request that begins under the cap and crosses it runs to completion. The final cost can therefore exceed the cap by at most one model request per running thread.

Async tools loosen that bound: scripts and calls still open at the cap can continue, so cost can go further past it. The budget is a bound on new work and not an exact stop, so the developer should set `max_list_cost.amount` (in cents) below the balance.